`cma-server` is the name that self-hosted Claude Managed Agents uses in releases after 0.15.0, replacing `cma-onprem`. The rename reaches command names and SDK helper package names. When you upgrade from 0.15.0 or earlier, go through your scripts, imports, and alerts, and update each one that names a command or an SDK helper package under the earlier name.